A game studio already runs a Claude Managed Agents agent that was created outside Terraform. The studio's DevOps engineer now keeps its infrastructure as code and wants that same agent brought under management instead of building a second copy.

The Anthropic Terraform provider, in public beta and installed from `anthropics/anthropic`, supports importing an existing agent as an `anthropic_beta_agent` resource. The agent is identified by its agent ID, which is passed to the `terraform import` command after the resource address:

```shell
terraform import anthropic_beta_agent.example_beta_agent '<agent_id>'
```

Here `anthropic_beta_agent` is the resource type, `example_beta_agent` is the resource's name in the configuration, and `<agent_id>` is replaced with the ID of the studio's agent. The resource's `deletion_protection` attribute defaults to `true`, which makes Terraform refuse to destroy or replace the agent until that attribute is set to `false` and the change is applied first.